**Q: I've used a number of Claude connectors. Which tools does the Rula one expose, and is there anything for booking or just lookup?**

The Rula Connector, which helps users find a mental health provider who takes their insurance, provides five tools to Claude:

```
get_provider
get_provider_slots
list_accepted_insurances
search_providers
start_booking
```

Booking is represented by `start_booking`. Three of the tool names refer to providers: `search_providers`, `get_provider` and `get_provider_slots`. The remaining one, `list_accepted_insurances`, refers to insurance. Rula's listing on the Claude marketplace presents these five names as the connector's tools and describes the overall function as searching by specialty and insurance carrier and browsing licensed mental healthcare providers.